`client.skills.delete`, called with a Skill's ID in the Claude Python SDK, takes away more than the top-level record of a custom Agent Skill. All versions of that Skill are deleted with it. Custom Skills belong to the whole workspace, so any API key with access to the workspace can make this call on any custom Skill uploaded there.

```python
import anthropic

client = anthropic.Anthropic()
client.skills.delete(skill_id="skill_01AbCdEfGhIjKlMnOpQrStUv")
```